**Our fallback logic retried a failed Claude Sonnet 5.5 request on a different model, and now the logs show this:**

```text
"thinking.type.between_tools" is not supported for this model.
```

**What went wrong?**

The retry carried `"thinking": {"type": "between_tools"}` to a model that can't take it. Only Claude Sonnet 5.5 accepts that thinking type, so the Claude API returns this 400 error for any other model. Have the fallback swap in a thinking type that the target model accepts.

If the target is Claude Sonnet 5.6, the message has a second part, the one given for models that always think: use `"thinking.type.adaptive"`, and set `"output_config.effort"` to `"low"` to minimize thinking.